**A supplier's new bank details and a login code on the same day**

An importer's inbox receives two sensitive emails one morning: a supplier asking to change its payment details, and a one-time password (OTP) for signing in to an account. The Gmail inbox traps guide in Anthropic's Small Business plugin treats them in opposite ways, on purpose.

The payment-detail change email is the wire-fraud case, handled separately in `inbox-manager`. The guide says to surface it loudly and undrafted rather than suppress it, because a fraudulent wire request is something the owner must see. The OTP stays silent: it is counted as handled and never quoted, because nobody but the owner should see it. The guide sums up the contrast as "Loud versus silent, both deliberate." The importer is alerted to the supplier's request, and the code stays in the inbox.